"In my work, a confident wrong answer is far worse than no answer," said a senior attorney at Carvana, quoted in Anthropic's customer case study. The attorney worked across large transaction document sets with a model that stayed consistent deep into long reviews. What the attorney prized was that it separated facts from estimates and pointed out gaps in the documents instead of covering them with plausible answers. That model, which Carvana offered to select power users outside engineering, was Fable.